**Q: Legacy service here, pinned to `computer_20250124`. A colleague says to budget 4,500 tokens of overhead like everyone else. Correct?**

That number belongs to a different version. About 4,500 input tokens is the overhead of `computer_toolset_20260801` with its default members. The earlier versions of Claude's computer use tool, `computer_20250124` and `computer_20251124`, have their own two figures:

- 466–499 tokens are added to the system prompt.
- About 735 input tokens are added for each tool definition, a value measured with `computer_20250124`.

Use those for your service. The separation runs both ways: these two figures don't apply to `computer_toolset_20260801`, so swap them out if you move to the toolset. On any version, screenshots and tool execution results returned to Claude consume further tokens.